An untraceable tolerance that looks plausible does more harm than an openly admitted gap, since people will believe it and later defend it to a customer. So when the requirement behind a nonconformance report cannot be located, nothing is made up: the report is flagged as blocking, `requirement_cited` stays null, and `requirement_not_locatable: true` is set. These are the instructions that ncr-writeup, a skill in Anthropic's Claude for Manufacturing plugin, gives Claude, with the rationale credited to the shared file `absent-is-not-zero.md`.